A new prospect often appears in neither of a firm's two CRMs, so failing to find them in the first is no reason to search the second. Claude is told to search one CRM and, whatever comes back (a match, several candidates, nothing or an error), immediately ask the advisor once which CRM is the book of record. Only after the answer does it continue, searching and writing to the named CRM alone. The prospect-intake skill in Anthropic's Claude for Financial Advisors plugin calls this the "Ask-Once, Then Route Convention".